Swap timing in background compaction (Claude API, beta `compact-2026-09-04`) follows one requirement: the very first request after the compaction block arrives should carry the swapped history. The reason is thinking that Claude generated while the summary was in progress, which stays valid when the swap is made promptly. A per-turn check meets the requirement. In this Python snippet, `pending` is the future for the compaction request, `sent` is the count of messages it held, and `swap_in` replaces those messages with the block:

```python
if pending is not None and pending.done():
    swap_in(history, pending.result(), sent)
    pending = None
```